**My Docker daemon's socket lives at a path of its own. How do I tell the self-hosted Claude Managed Agents Compose workers where to find it?**

Use the `CMA_DOCKER_SOCKET` variable. Set it in `.env` to the path of your daemon's socket, then run this again in the terminal you keep for `docker compose`:

```bash
docker compose up -d
```

You'll know the setting is needed when a worker exits with a message naming `CMA_DOCKER_SOCKET`, which is what happens if it can't reach the socket. That message appears in `docker compose logs sandbox`. From the chat side, the sign is an agent that replies but whose tool call never finishes, because no worker is polling the environment.